**An agent loop receives tool calls it shouldn't run**

Picture an agent loop that executes each tool call Claude returns and then adds the assistant turn to its message list. One situation calls for skipping both actions and dropping the response: the output failed to match the structured outputs schema. The Claude API can signal this case, on models later than Claude 5.5, with `stop_reason: "schema_enforcement_failed"`. Seeing that value, the loop's first move is to throw the response away, run none of its tool calls, and keep it out of the history.